Organizations that plan to use Claude Cowork on a third-party platform have two guides written for that case. Security is the subject of one, the "Claude Cowork Security Overview (Third-party platforms)." The other takes on the topic as a whole and is named "Cowork on third-party platforms." Rollout teams can reach both through Claude Academy.